Jonah has joined a growth team and hears colleagues argue about what a typical basket is worth, what a buyer brings in over time, and what it costs to win one. He wants to see how such measures can be pinned down. The glossary in the example skill from `data-context-extractor`, in the `data` plugin of Anthropic's repository anthropics/knowledge-work-plugins, defines three of them for the fictional company ShopCo. Two rest on NMV (Net Merchandise Value), which is total order value minus returns and discounts.

AOV (Average Order Value) is NMV divided by order count, excluding $0 orders. LTV (Lifetime Value) is total NMV per customer since the first order, noted as a rolling calculation that updates daily. CAC (Customer Acquisition Cost) is marketing spend divided by new customers, calculated by cohort month.